Tomasz, a translator, wants every sentence he types in his chat window to reach a backend agent unchanged, and he wants the agent's wording back untouched.

The Managed Agents MCP server quickstart (TypeScript, in anthropics/claude-quickstarts) exposes Claude Managed Agents sessions as tools, and it recommends relay-mode text for a Project's custom instructions. That text fixes the order of calls for the frontend Claude that Tomasz chats with:

> On the first user turn: `list_agents` (if needed) → `create_session` → `send_message(user text verbatim)` → `wait_for_idle` → return the `reply` verbatim. On later turns: `send_message` → `wait_for_idle`. Do not answer from your own knowledge, and do not paraphrase the backend's reply.

The session is created on the first turn only. Afterwards each message takes two calls: one sends his words, and `wait_for_idle` blocks until the agent finishes so that its `reply` can be shown.